Having worked on the hosted Managed Agents service doesn't prove that an image is ready for a self-hosted Claude Managed Agents server. An image that never starts `cma-with-repositories`, for example, runs sessions with no repository and reports no error. Ask whether `jq`, `curl`, ripgrep, and Git at version 2.38 or newer are installed, and whether Kubernetes images have an `nc` that handles IPv6, `-z`, and `-w`. Confirm that `TERMINFO`, `INPUTRC`, `HISTFILE`, and `histchars` are set, and that the release archive's `cma-with-egress` and `cma-with-repositories` are present. Together, these items are the requirements for a custom sandbox image.